**Q: GovCloud region with Bedrock and Claude Desktop on 3P. Same hostnames as other regions? Do I have to configure FIPS myself?**

The hostnames are different, and the switch is automatic. When Claude Desktop on third-party (3P) uses Amazon Bedrock in an AWS GovCloud region (`us-gov-*`), the app uses the FIPS endpoints in place of the standard ones:

| Standard host | Host in `us-gov-*` regions |
| - | - |
| `bedrock-runtime.<region>.amazonaws.com` | `bedrock-runtime-fips.<region>.amazonaws.com` |
| `bedrock.<region>.amazonaws.com` | `bedrock-fips.<region>.amazonaws.com` |

Your part is the perimeter firewall. Allow the two `-fips` hostnames with your region filled in, since rules copied from a deployment outside GovCloud name the standard hosts and won't match this traffic.